**Q: I wrote `callTool(name, input)` and `approvedByUser(name, input)` for the simple Managed Agents example. Can I reuse them untouched in the reference loop?**

Update both first. These are the two functions you supply in a TypeScript client for Claude Managed Agents: `callTool` runs a custom tool and `approvedByUser` asks a person whether a call may run. The basic streaming loop passes them a name and an input. The reference custom tool loop (`@anthropic-ai/sdk` 1.19.0 or later) adds an `AbortSignal`:

```typescript
const approved = await approvedByUser(call.name, call.input, signal);
text = await callTool(call.name, call.input, signal);
```

Accepting the extra argument is half the change. Each function should also stop when the signal aborts, which means `callTool` quits its work and `approvedByUser` stops waiting for an answer.